**What do I put in my pom.xml to use Claude Managed Agents from Java?**

You add the Anthropic Java SDK, which is where the Managed Agents bindings for Java live. The Maven groupId is `com.anthropic` and the artifactId is `anthropic-java`. Anthropic's Managed Agents guide for Java shows version `3.24.0`:

```xml
<dependency>
    <groupId>com.anthropic</groupId>
    <artifactId>anthropic-java</artifactId>
    <version>3.24.0</version>
</dependency>
```

With that dependency in place, you build a client and reach the Managed Agents resources, which are in beta, through `client.beta()`. For example, `client.beta().agents()` handles agents and `client.beta().environments()` handles environments.